**Q: A Message Batch we ran on Claude Platform seems to be gone, results included. Is there a log that shows whether somebody deleted it?**

Check the Claude Compliance API activity feed at `GET /v1/compliance/activities` for the type `platform_message_batch_deleted`. That activity records that a Message Batch, together with its results, was deleted via `DELETE /v1/messages/batches/{message_batch_id}`.

```
GET /v1/compliance/activities?activity_types[]=platform_message_batch_deleted
```

Each of these activities has a `message_batch_id` field holding the deleted batch's ID, in a form like "msgbatch_01HX...". Match it against the batch you are missing. The activity also includes an `actor` field. A page can hold fewer than `limit` activities while `has_more` is `true`, so keep paging until `has_more` is `false`.